The `anthropic-beta: ce-project-tags-2026-10-09` header is mandatory on every request to the List Project Tag Values endpoint of the Claude Admin API:

```
anthropic-beta: ce-project-tags-2026-10-09
```

The SDKs and the `ant` CLI send it automatically, so it has to be added by hand only in direct HTTP calls such as curl. A request that lacks the header returns `404`. The same status is returned to an organization that doesn't have access to project tags, whose Admin API is in beta for eligible Claude Enterprise organizations.